Nadia, a freelance management consultant, keeps a note on her phone listing how she likes client reports to look. She wants Claude to follow it automatically, but she doesn't write code and assumes that building something reusable is beyond her.

She can create a Claude Skill, a reusable package of instructions, simply by describing it to Claude in conversation. With code execution and file creation on in Settings > Capabilities > Skills, her request covers four things:

- What the Skill should do, such as applying design thinking to visual output.
- When it should activate, for example on requests for presentations, spreadsheets, HTML artifacts, PDFs or anything visual.
- The frameworks, standards and processes Claude should follow.
- The reference files it should include, such as a checklist of questions to ask before delivering.

She ends by asking Claude to create the Skill with all the necessary reference files.